A one-step revert is the reason old code and prompt files remain in the repository, unused, while a replacement for a subagent is evaluated. The models cannot reach them, because the old path has been removed from all prompts, tool lists and target lists, so the score describes the system that would be kept. Deletion waits until the person says keep, and a deletion that would alter anything a model sees counts as a separate change needing a separate variant (its own scored eval run). The rule is part of the `single-agent-loop` skill in Anthropic's single-agent-loop-kit repository.